A Claude API citation showing `start_page_number` 1 and `end_page_number` 2 refers to just the first page of a PDF, since pages count from 1 and the end number is excluded. Alongside those two fields, the citation gives the passage in `cited_text` and identifies the PDF with `document_index` and `document_title`. Citations of this shape, produced for PDF documents, have the type `page_location`.